**Q: I pressed Option+T in Claude Code to switch off thinking on Opus 5.6 and it says "Thinking can't be turned off". Is something broken?**

Nothing is broken. Extended thinking, the reasoning Claude emits before it responds, can't be switched off in Claude Code on Opus 5.5 and later, Sonnet 5.5 and later, Haiku 5.5, or the Fable models. Opus 5.6 is in that group. For these models, both the session toggle (`Option+T` on macOS, `Alt+T` on Windows and Linux) and the thinking row in `/config` display `Thinking can't be turned off`.

The control that remains is the effort level, which governs how much the model thinks. Run `/effort` at the Claude Code prompt and pick a lower level for less thinking or a higher one for more.